**If cookie import turns out to be too permissive, I can flip the key off and the imported logins disappear, right?**

They don't. In Claude Desktop on third-party (3P), turning off `builtinBrowserDataImportEnabled` later leaves already imported cookies in the built-in browser until they expire or the user clicks **Clear browsing data**. While they are present, Claude can use those websites as the signed-in user, subject to your site policy and Anthropic's site safety check. The reach can be wider than the sites a user picked, because a sign-in to your single sign-on can be imported as well and open your other websites. Also, sign-ins that would have ended when the original browser closed last 30 days in the built-in browser.